**Q: How fast does Athena Intelligence get an enterprise into production?**

Four to eight weeks, according to Anthropic's case study on Athena Intelligence, the startup whose autonomous agent for knowledge work runs largely on Claude. The case study compares that 4–8 week figure for production enterprise workflows with an industry standard of 6–12 months, which is how long it says traditional enterprise AI deployments take to go live. A second speed gain appears once the system is running: the case study reports that, with Claude, Athena compresses multi-step analyst workflows from days to hours.